`CLAUDE_ENV_FILE` variables, which Claude Code hooks persist for later shell commands, also reach PowerShell commands in Claude Code v2.1.296 or later. PowerShell never runs the file. Claude Code reads the assignments and copies them into the command's environment, provided every line is blank, a `#` comment, or a plain assignment. That check spans what all hooks in the session wrote plus any script `CLAUDE_ENV_FILE` was set to before launch. A sandboxed PowerShell command receives none of the variables. On Windows, a variable whose value contains `/` or `\` is not passed, because Git Bash and Windows write paths differently.